# Which stored values go stale after a Linked billing change

A back end that uses Linked billing, the beta Claude API feature through which customers pay for your product's Claude usage from their own Claude organization, keeps a few values per customer: a user profile, a connection ID and, depending on how it bills, OAuth tokens. Editing an app that customers already use can outdate some of them.

Two recovery terms appear in the table. To *approve again* is to send the customer through the approval they completed at first link, reusing their user profile and leaving them linked beforehand. To *link again* is to follow Anthropic's separate procedure for linking a customer again, which covers each case.

| Change | Customer action | What you do with stored values |
| --- | --- | --- |
| Adding refresh tokens | Approve again with `billing:attribution offline_access`, after you turn on **Offline access** on the **Permissions** tab | Overwrite the connection ID with the one that the code exchange returns |
| Changing the operator service account | Link again, but only customers whose tokens you use | Nothing for customers billed solely as the operator |
| Replacing an archived operator service account | Every customer links again with their existing user profile, after you unlink them in the Console | Save the new connection ID and OAuth tokens over the earlier ones |

The operator service account is the non-human account that bills your linked customers. In both operator rows, the new account has to be a member of the app's default workspace, and your back end has to authenticate as it. For an archived operator, create another service account and its federation rule, open the **Client authentication** tab, click **Change** under **Operator service account**, select the account and click **Change service account**. Give the change a few minutes before customers link.